**Why a path object gets rejected**

A path written as an object rather than a string fails if `"literal": true` is missing or if any key beyond `path` and `literal` is present. The form is also unavailable in `credentials.files`. It is accepted in `denyRead`, `allowRead`, `allowWrite` and `denyWrite`, where it names a path that is never treated as a glob. Those are the rules for literal-marked entries in Anthropic Sandbox Runtime (srt).

```json
"allowWrite": [{ "path": "/work/*.env", "literal": true }]
```